**Code review: refreshing a preference in a Managed Agents memory store**

A pull request adds an admin action that corrects a formatting preference held in a Claude Managed Agents memory store (beta). A memory store holds memories, path-addressed pieces of content that persist across agent sessions. The memory `mem` already lives at `/preferences/formatting.md`, and the submitted Python code is:

```python
client.beta.memory_stores.memories.create(
    store.id,
    path="/preferences/formatting.md",
    content="CORRECTED: Always use 2-space indentation.",
)
```

**Comment 1: wrong operation.** Create does not overwrite, so this call cannot replace what is already stored. Changing an existing memory is the job of the update endpoint, `POST /v1/memory_stores/{memory_store_id}/memories/{memory_id}`, exposed in Python as `client.beta.memory_stores.memories.update()`. It targets the memory by its ID and can alter `content`, `path`, or both in one request.

**Comment 2: concurrent writers.** Sessions with `read_write` access can modify this store while an admin is editing. A write landing between our read and our update could be overwritten. Guard against that with optimistic concurrency, which means sending the hash of the content we read as a `content_sha256` precondition:

```python
client.beta.memory_stores.memories.update(
    memory_id=mem.id,
    memory_store_id=store.id,
    content="CORRECTED: Always use 2-space indentation.",
    precondition={"type": "content_sha256", "content_sha256": mem.content_sha256},
)
```

**Comment 3: the mismatch path.** With the precondition in place, the update is applied only while the stored content still hashes to the value we sent. If someone changed the memory in the meantime, our edit does not go through. Please handle that case by reading the memory again and retrying against its fresh state, after checking that the correction still makes sense for the new content.